**Designing a table for sharing records**

Omar is a data engineer at an insurance broker, and he needs columns for storing who has been given each member-owned Plugin. The response of List Plugin Shares (`GET /v1/organizations/plugins/{plugin_id}/shares`) in the Claude Plugins API, available to Claude Enterprise organizations only, sets the layout. It has two top-level fields: `data`, an array of PluginShare objects, and `next_page`, the pagination token.

```json
{
  "data": [
    {
      "granted_at": "2026-03-14T09:26:53.589793Z",
      "plugin_id": "plugin_01JyHfbRkZvD1gW7oTqXc3Ne",
      "target": {
        "type": "organization"
      },
      "type": "plugin_share"
    }
  ],
  "next_page": "page_MjAyNi0wOS0xNlQxNDowNTowOVo"
}
```

Each PluginShare has four fields. `type` is always `plugin_share`, `granted_at` is a date-time, `plugin_id` identifies the Plugin, and `target` says who the Plugin is shared with. Omar stores the last three and skips the constant `type`.